# How to get a /performance-optimization command in Claude Code

Claude Code turns markdown files in `.claude/commands/` into custom slash commands, which are reusable prompts called by typing a slash and the file's name. Anthropic's guide to CLAUDE.md files, published November 25, 2025, notes that these files need not be written by hand.

**1. Ask Claude to create the command.** The guide's sample request is:

```
Create a custom slash command called /performance-optimization that analyzes code for database query issues, algorithm efficiency, memory management, and caching opportunities.
```

According to the guide, Claude writes the markdown file to `.claude/commands/performance-optimization.md`, and the command can be used immediately.

**2. Compare the result with the guide's longer example.** The sample request mentions four topics, while the guide's own `performance-optimization.md` covers seven: database and data access, algorithm efficiency, memory management, async and concurrency, network and I/O, frontend performance, and caching. Two of its checklists read as follows:

```markdown
### Network & I/O
- Excessive API calls (missing request batching)
- No response caching strategy
- Large payloads without compression
- Missing CDN usage for static assets
- Lack of connection reuse
```

```markdown
### Caching
- Missing HTTP caching headers
- No application-level caching layer
- Absence of memoization for pure functions
- Static assets without cache busting
```

**3. Check how the command receives its input.** The guide's example ends with the `$ARGUMENTS` placeholder under the label "Code to review," and this is where the code to be analyzed enters the prompt. Commands also support numbered placeholders such as `$1` and `$2` for passing specific files or parameters.

**4. Run it.** Once the file exists, `/performance-optimization` is available in any conversation.